**"Pending" compared with omitted in the drift-analysis template**

The template `templates/drift-analysis.md`, part of the portfolio-rebalance-review skill in Anthropic's Claude for Financial Advisors plugin, handles missing material in two ways. Gaps in performance data get a "pending" placeholder, while several other items are removed altogether.

| Item | Condition | Treatment |
|---|---|---|
| Benchmark return | Not tied to this household by the system or report it comes from | "— pending assigned benchmark" |
| Performance | Nothing connected or supplied gives it | "— pending [system]" |
| Fee basis line | No included read carries the analytics platform's own advisory-fee assumption | Omitted |
| Drift vs. [Reference] | The run was only a risk or scenario question, with no reference to drift against | Omitted whole |
| Risk & Scenario Analysis | The analytics pass did not run | Omitted whole, never "pending" |
| Further reads | The advisor accepted none | Omitted whole |

The three removable sections are the last three of the six that open the document. Executive Summary, Data Note and Current Allocation come first, followed by Drift vs. [Reference], Risk & Scenario Analysis and Further reads.

When the material is present, each item has a set form. Performance covers QTD, YTD, 1yr and 3yr, net of fees, against the assigned benchmark, as stated by a connected system or by a report the advisor uploaded or pasted. The Fee basis line gives the platform's assumption and how it differs from that net-of-fees performance. The drift table has five columns (Asset Class, Target %, Current %, Drift and $ Over/Under), plus a line on how the household's sleeves, or portfolio portions, were mapped onto the reference's if they did not match one to one. Risk figures are the platform's own, quoted and not recomputed, each paired with the reference named in the Data Note.